An operations manager at a nonprofit hears that Prosper Global uses Claude in two different ways and asks whether that meant two rounds of contracts and paperwork. It did not. The humanitarian organization works with Anthropic through the Claude Enterprise interface for day-to-day work and the Claude API for production work such as automated grading, all under one set of commercial terms and one Data Processing Agreement. Its team completed the vendor security review forms and a formal privacy impact assessment from Anthropic's published documentation, dealing with a single provider. Nayid Orozco, AI Solutions and Delivery Manager at Prosper Global, described the effect: "For a nonprofit that does not have a large procurement or security team, that consolidation genuinely shortened the review."